Late on a Sunday night, a clothing supplier to Lotte Homeshopping has a routine question about the checks its new jacket must pass. Moni, the Korean home shopping operator's AI assistant, is built for this case. Anthropic's case study lists four things Moni uses Claude to do. It automatically analyzes and interprets guidance documents and test reports. It delivers consistent quality assurance (QA) guidelines and responses across all partner interactions. It handles routine inquiries that previously required human specialists. And it provides 24/7 support, which the case study says eliminates delays in partner communications. The supplier can therefore ask Moni that night.